**Q: If I mark a plugin tool `blocked` in Claude Desktop on 3P, does that also stop `mcp_tool` hooks from calling it?**

It depends on who runs the server. In `orgPluginSettings`, the key that locks tools on plugin-provided MCP servers:

- `blocked` stops an `mcp_tool` hook's call to a server that the app serves itself, such as most servers in the org-plugins folder.
- `ask`, or having no entry, can stop the call in SSH sessions. In local sessions, neither stops it on any plugin server.
- No permission value stops a hook's call to an SSH host's server or to a plugin server that Claude Code runs.

Stopping the hook's call does not stop the action that the hook protects. Whatever a stopped hook guards can still run.